Most long silent stretches on workflow automation tasks went away in Anthropic's testing of Claude Fable 5.2 after one sentence was added to the system prompt. No harness changes are involved, which makes it the option for developers who cannot append a silence reminder during a turn or whose platform does not offer mid-conversation system messages. The sentence is "Every few tool calls, give the user a one-line update on where things stand."